**Claude Code features that break behind a rewriting gateway**

Some Claude Code features stop working when a gateway between Claude Code and the model provider removes or alters what passes through it. To keep them working, the gateway leaves the request body as it is and relays two headers untouched, `anthropic-beta` and `anthropic-version`, in both directions. This is the requirement to forward headers and body unchanged, one of the conditions every LLM gateway must satisfy before an organization rolls it out for Claude Code.